The agentic identity spectrum is the model that Anthropic Deputy CISO Jason Clinton uses to describe the identities under which AI agents act. One end is the system service account and the other is the human credential, and he says everything Anthropic deploys sits at one of those two ends. In the middle, an agent carries a person's delegated identity into systems that person is not watching. Clinton says accountability gets ambiguous there, and that ambiguous accountability is how incidents become unexplainable.